An estimator is short of time and wants a quote built for an inquiry that nobody has formally approved. A colleague mentioned earlier that the job looked fine, and he assumes that is enough.

In the claude-for-manufacturing plugin it is not. Under the intake form contract, the `quote-build` skill reads the form's `bid_decision_state` field (`draft`, `confirmed` or `declined`) and does not infer approval from context. A passing remark leaves the form in `draft`.

A form still in `draft` can be quoted, on one condition: the estimator says so in the run. The quote then records that it proceeded on an unconfirmed recommendation. His options are to move the state to `confirmed`, which only an estimator can do, or to state in the run that `quote-build` should go ahead on the draft.